**My `screenshot` handler replies "saved to shot.png". Is that enough?**

Hobby project here, Python, Claude API computer use with `computer_toolset_20260801`. My click and typing handlers return short strings, so I did the same for screenshots.

That member is different: `screenshot` is answered with the picture itself, as an image block. Set the `tool_result` content to a list containing that block:

```python
def capture_screenshot(png_base64):
    return [
        {
            "type": "image",
            "source": {
                "type": "base64",
                "media_type": "image/png",
                "data": png_base64,
            },
        }
    ]
```

The `data` value is your captured PNG, base64-encoded. Check its dimensions first. The image must already fit the model's image size limits, because the API doesn't downscale it and rejects an oversized `tool_result` image with a validation error.